Dmitri, a systems administrator, sees a blocked session labeled `version_below_minimum` from a developer who installed the newest Claude Code release yesterday. Telling her to upgrade makes no sense.

The label comes from `error.type` on a `refused` `claude_code.managed_settings_resolved` OpenTelemetry event, which Claude Code v2.1.274 or later sends when managed settings stop a session. Despite its name, `"version_below_minimum"` covers both directions: a version lower than `requiredMinimumVersion` and a version higher than `requiredMaximumVersion`. Dmitri should compare her version against both limits.

Another value in his queue, `"policy_invalid"`, also has two meanings. Either the managed settings contain an error that keeps Claude Code from starting, or an admin source failed to load for some reason other than a denied read, leaving Claude Code unable to check organization login or provider enforcement. For that one he checks both the policy content and whether its source loads.